**Q: I listed my worker agent in the `multiagent` block. Doesn't the orchestrator automatically see the worker's system prompt?**

It doesn't. In a Claude Managed Agents multiagent team, nothing on the server shows the workers' prompts to the orchestrator, the model that plans the work and hands out tasks. The orchestrator knows only what you tell it, so its own prompt has to describe accurately how the workers behave. Cost is at stake as well: the economics of the orchestrator pattern, in which a frontier model plans and cheap workers do the token-heavy reading, depend on that description being accurate. If you change a worker's prompt, check that the orchestrator's description of it still matches.